The Managed Agents `advisor` setting (beta, not on Amazon Bedrock) has a counterpart on the Messages API, where the advisor, a model consulted for strategic guidance, is a server tool. The two differ in configuration and in delivery. In Claude Managed Agents there are no `max_uses`, `max_tokens`, or `caching` fields to set. Guidance also comes back through thread events instead of appearing in `advisor_tool_result` blocks.